**Q: I keep mixing up MCP and Strands. My understanding is that MCP connects an agent to data and tools, and Strands is what you build the agent with. Have I got that the right way round?**

Yes, that matches how Anthropic's financial services guide to building autonomous AI agents divides the work. In the guide, the Model Context Protocol (MCP) serves to provide agents with secure access to relevant data and tools. The Strands Agents SDK has a different purpose: building and running agents with minimal code. One small addition to your summary is that Strands covers running the agent as well as building it. The guide lists both among the services and solutions that support agentic development on AWS.